**Q: I assumed everything Claude Desktop on 3P sends is HTTPS on 443, but our exported list has an entry with a colon and another number after the hostname. Is that a bug?**

That entry is expected. Port 443 over HTTPS is the default for the fixed hosts that Claude Desktop on third-party (3P) uses, such as `downloads.claude.ai`, but URLs that an admin configures can name another port. `inferenceGatewayBaseUrl` and `otlpEndpoint` are two examples of such settings, and `otlpEndpoint` can even use plain `http://`.

The list exported from the **Egress** section of the in-app configuration window writes such an entry as `host:port`. Allow that host on the port shown, because a rule that covers only 443 won't match it.